A game studio deploys its build-status MCP server's tunnel with Argo CD and gave the install its own name, `builds-tunnel`. The troubleshooting commands come only in Helm and Docker Compose flavors, and the engineer isn't sure which to copy.

Checks for an MCP tunnel in Claude Enterprise follow these conventions unless a step says otherwise. Argo CD and `kubectl apply` installs, including Kustomize, use the Helm instructions wherever the tool has none of its own. Helm commands assume `values.yaml` and the name `mcp-tunnel`, and an install with another name uses that name in place of `mcp-tunnel` in each step and command. Docker Compose commands run in the install's deployment directory.

The studio's pod check becomes:

```bash
kubectl -n builds-tunnel get pods -l app.kubernetes.io/component=gateway
```

Research preview tunnels in claude.ai need release 3.0.0 or later for these checks.